**The `description` key on tool schema properties**

`description` is the key added to each property in a tool's JSON schema for Claude on Amazon Bedrock, where a property represents one argument of the tool function. A detailed description helps Claude understand exactly what the argument does and how to use it. Adding these descriptions is the most important step in creating the schema. Here a string property named `primary_id` has the key, with three dots marking where the text goes.

```json
{
  "primary_id": {
    "type": "string",
    "description": "..."
  }
}
```